**Do I still have to send the ce-plugins beta header when retrieving a plugin marketplace?**

It is optional. The Claude API's Get Plugin Marketplace endpoint, part of the Plugins API for Claude Enterprise organizations, accepts `anthropic-beta: ce-plugins-2026-09-01` but does not require it. If you leave that beta header out, the request must include the `anthropic-version` header. This call omits the beta header and sends the version header instead:

```bash
curl https://api.anthropic.com/v1/organizations/plugin_marketplaces/$MARKETPLACE_ID \
    -H 'anthropic-version: 2026-10-21' \
    -H "Authorization: Bearer $ANTHROPIC_API_KEY"
```

Existing code that already sends the beta header can keep sending it, since the endpoint still accepts it.